Some review standards live only in senior associates' heads, while others are written in a thorough playbook with current templates. The second kind gives Claude better material and leads to a stronger standards guide. A team working from informal knowledge can treat the setup as a chance to formalize its approach before asking Claude to systematize it. When choosing which workflow to turn into a Claude legal review Project first, pick the best-documented one.